Grace, an indie developer, keeps a small third-party widget running that displays how much of her Claude usage she has consumed. Lately Claude Code shows `Login expired` again and again, even though she signs in each time.

Repeated `Login expired` messages in Claude Code are a reason to check what else uses the saved login. A program other than Claude Code that can use it, such as a tool that shows usage, is one candidate. Grace can test this directly: she quits the widget and then runs `/login` in Claude Code. She watches whether the logouts continue. If they stop, she should keep that program from starting again.